**Q: I created a Workspace through the Claude API and never set `data_residency`. What did I end up with?**

You got the defaults. When a Create Workspace request (`POST /v1/organizations/workspaces`) omits `data_residency`, the Workspace is configured with these values:

```json
{
  "workspace_geo": "us",
  "allowed_inference_geos": "unrestricted",
  "default_inference_geo": "global"
}
```

In practice, the Workspace's data is stored in the `"us"` region, every inference geo is permitted, and requests that omit the inference geo parameter use `"global"`. The storage region and the default inference geo are separate settings, so `"us"` storage does not mean the default inference geo is `"us"`. The returned Workspace object shows the applied values in its own `data_residency` field.